**`workspace_id` on platform agent activities**

`workspace_id` is an optional, nullable string on the `platform_agent_created`, `platform_agent_archived` and `platform_agent_deleted` activities, which the Claude API lists at `GET /v1/compliance/activities` when an agent is created, archived or deleted on the API platform. Its value is a tagged workspace ID such as `wrkspc_01HX...`. The field is optional because org-scoped credentials may not resolve a workspace at request time.

```json
{
  "type": "platform_agent_created",
  "agent_id": "agent_01HX...",
  "workspace_id": "wrkspc_01HX..."
}
```